**`dpkg-name`, `signed-by` and `trusted=yes` for the Claude Desktop offline package**

`dpkg-name`, a tool in the `dpkg-dev` package, renames the offline Linux `.deb` of Claude Desktop on third-party (3P) before you add it to your own apt repository. Download the new `.deb` and check its signature first. `signed-by`, placed in each device's apt source, names the key that you used to sign the repository, which is a key of your own. `trusted=yes` shouldn't be used, because it makes `apt` accept your repository without a valid signature.